**Q: Which tools do I hook up for an outside counsel billing review in Claude Cowork?**

Add one connector for each tool you want Claude to use. A connector lets Claude work directly with one of your systems. Three are suggested for an outside counsel review in Claude Cowork: iManage, NetDocuments and Microsoft 365. The first two are matter systems that hold the billing and matter data, while Microsoft 365 lets the variance table come out as Excel and the talking points as Word. You control the permissions and access that Claude has.